Imagine an agent in the Claude Managed Agents beta trying to run `rm -rf /workspace/reports` through `bash` while the server evaluates that tool's calls under the `auto` policy. If the server refuses the command as high-risk, your client can spot the refusal on the event stream by these fields of the event:

```json
{
  "evaluated_permission": "deny",
  "evaluation": {"type": "auto", "evaluated_permission": {"type": "deny", "reason_code": "high_risk"}}
}
```

The event carrying them has type `agent.tool_use`, with `name` set to `bash` and the command under `input`.